**Claude's suggestions in a Cowork project**

Suggestions are pieces of work that Claude proposes in a Cowork project's chat. Claude starts none of them by itself. To start a thread on one, the user selects it. Claude can offer them in its opening message in a user's first project, and in any project the user can ask Claude to suggest what to start. The feature requires an organization that deploys Claude Desktop with its own model provider and has turned on the project coordinator.